Lena put her team's code review conventions in a `CLAUDE.md` file at the top of her Claude Code plugin. After installing the plugin, colleagues notice that Claude shows no sign of having seen those conventions.

A `CLAUDE.md` at the plugin root isn't loaded as context. Running `claude plugin validate` in the shell would have flagged it, since the command warns when it finds that file there.

Instructions that should load into Claude's context belong in a skill. Skills live in the plugin's `skills/` directory, with one `<name>/SKILL.md` per skill. Lena moves the text and removes the root file:

```text
team-tools/
├── .claude-plugin/
│   └── plugin.json
└── skills/
    └── review-conventions/
        └── SKILL.md
```